Match recaps for an amateur football league come from Claude, and the league's contractors work in six languages. A Java contractor copies a class name from the Python service, swaps the package, and gets a compile error.

The Claude API error code `enforced_spend_limit_reached` signals the monthly spend cap, and its class name has a different suffix depending on the SDK. Three languages use `Error`:

- Python: `anthropic.EnforcedSpendLimitReachedError`
- TypeScript: `Anthropic.EnforcedSpendLimitReachedError`
- Ruby: `Anthropic::EnforcedSpendLimitReachedError`

Three use `Exception`:

- Java: `com.anthropic.models.EnforcedSpendLimitReachedException`
- PHP: `Anthropic\EnforcedSpendLimitReachedException`
- C#: `Anthropic.Models.AnthropicEnforcedSpendLimitReachedException`

The C# name also carries an extra `Anthropic` prefix. In every language, this branch goes before the one for HTTP 429, because the Messages API returns the code with that status. The class does not catch an error event in a started stream. Contractors should use the latest SDK version.